Ultrareview, the Claude Code review started with `/ultrareview`, has a size limit on what it reviews. The limit applies to diffs and to pull requests. An oversized diff produces `Diff is too large for ultrareview`. An oversized pull request produces `PR #<N> is too large for ultrareview`, where `<N>` is the number of the pull request.